Materialization paths, meaning cache directories, virtual mounts or any other place where a host puts skill content, have a naming requirement in SEP-2640, the Final MCP Skills Extension proposal created 2026-04-23. Such a path MUST encode the identity of the server as well as the skill's `uri`. As a result, skills with the same URI from different servers land at distinct paths, and the originating server is recoverable from the path.